**Exercise: predict what each tag filter matches**

An organization stores two project tag keys, `team` and `region`. For each filter below, sent to the Usage and Cost Analytics API with the beta header `analytics-usage-cost-2026-08-24` (project tag reporting is in beta), work out the result before you read the answer.

**1.**
```
tags[claude_project][team][]=search
tags[claude_project][team][]=ads
tags[claude_project][region][]=emea
```
The report covers usage where `team` is `search` or `ads`, and `region` is also `emea`. Values under one key are joined by OR. Separate keys are joined by AND.

**2.** `tags[claude_project][TEAM][]=Search`

`TEAM` finds the `team` key, because keys in a report request ignore case. `Search` doesn't match `search`, because values are case-sensitive. Rows spell a key the way it's stored, whatever spelling the request used.

**3.** `tags[claude_project][region][]=`

The empty entry selects usage that has no value for `region`. In the SDK or the `ant` CLI, an empty string does the same.

**4.** `tags[claude_project][regoin][]=emea`, and then `tags[claude_project][regoin][]=`

The misspelled key was never created. The first filter matches nothing, and the second matches all usage.

**5.** Twelve values for `team` and nine for `region`.

The request fails with a `400` error. The cap is 20 tag values for the whole request, and this one has 21.

**6.** Which of these filters could show up in request logs?

All of them could, since filter keys and values are part of the URL. To keep a value such as `emea` out, send `group_by[]=tags.claude_project[region]` within the grouping limits and read the `emea` rows. The key `region` remains in the URL.